**Refresh-token customers: before and after a new default workspace**

A refresh token gets a Linked billing (Claude Platform OAuth beta) customer new access tokens without another approval. If the app's earlier default workspace, where customer-token requests run, is archived too soon, refreshing has two possible results:

| Timing | Result of a refresh |
| --- | --- |
| No new default workspace chosen yet | `invalid_grant` |
| New default workspace chosen | The connection ends |

Stop refreshing these customers immediately. After choosing the new workspace, link each of them again.